Claude working across Excel and PowerPoint is illustrated in Anthropic's "Cowork and plugins for finance" announcement with the case of an equity analyst. The analyst asks Claude to analyze earnings, update a financial model and build a summary slide, and does all three without switching tools. Anthropic adds that when inputs change, Claude automatically updates the rest of the workflow.